**My agent on Claude Opus 5 keeps handing tiny jobs to helper agents, and runs got slower and pricier. Is that normal?**

Yes. Those helpers are subagents, separate agents that the main one launches to handle part of the work, and Claude Opus 5 delegates to them more readily than prior models did. Delegation pays off when a track of work is sizeable and truly independent. Applied to small tasks, it multiplies both cost and time.

If your harness (the software running your agent) supports subagents, you have two controls. One is explicit prompt guidance describing which scenarios justify delegating. The other is a deterministic cap, a fixed limit on how many agents can be launched.